**Usage limits in the merged Claude experience**

Usage limits on your plan cover everything you do with Claude in the new experience that merges Claude Cowork and chat. Requests don't all use the same amount: longer agentic tasks, where Claude works through steps such as searching the web, running code, or creating files, generally use more than a quick question. The new experience is rolling out in stages on Pro, Max, and Ultra plans, and Team and Enterprise plans have it where Chat and Cowork unified is turned on.